Bedrock and Vertex tie the preserved-thinking 400 to a date when `prefix_mismatch_behavior` is unset. The 400, which rejects a request whose history before a `thinking` block was edited, applies to accounts and projects that first used Claude there on or after August 31, 2026. Accounts and projects that started earlier might or might not get it. Claude Opus 5.6, Claude Sonnet 5.6, Claude Fable 5.2, Claude Mythos 5.2 and Claude Mythos 5.1 are excepted from the uncertainty around an unset field.